**Webhooks from Claude Managed Agents stopped cold and the endpoint says `disabled`. How do I find out why?**

Read the endpoint's `disabled_reason`, a machine-readable value that Managed Agents (beta) sets when it auto-disables an endpoint. It will be one of these:

- `auto-disabled: endpoint URL returned a redirect (3xx)`
- `auto-disabled: endpoint URL resolved to an invalid address`
- `auto-disabled after sustained delivery failures`

Each case can be undone. Resolve the underlying problem, then re-enable the endpoint in Console. Skip that step if you've replaced it with a new endpoint, as you would after moving to another URL.

Turning it back on doesn't recover the gap: events emitted during the disabled period aren't replayed, so list or fetch the affected resources through the API to catch up.